`MessageParam` as a declared parameter type or return type causes a `TypeError` in the Claude API PHP SDK for API version `2026-10-21`. No object is a `MessageParam` in that SDK, so the declaration must list the three role classes:

```php
// Before
function send(MessageParam $message): void {}

// After
function send(UserMessageParam|AssistantMessageParam|SystemMessageParam $message): void {}
```